Comparing the configurations in a skill test calls for three numbers per configuration: pass_rate, time and tokens, each expressed as mean ± stddev and accompanied by the delta. Those figures end up in `benchmark.json` and `benchmark.md`. To generate both files from an iteration's graded runs, the skill-creator skill in Anthropic's claude-plugins-official repository uses the command below, which is executed from the skill-creator directory.

```bash
python -m scripts.aggregate_benchmark <workspace>/iteration-N --skill-name <name>
```